When a prompt to Claude opens with a straightforward statement of the task, says exactly what is wanted with no beating around the bush, and sticks to simple language that anyone can understand, it meets the principle that Claude Academy calls being "clear." The line "Write three paragraphs about how solar panels work" fits this description, since it puts the task first and uses plain words.